**Two `read_network` calls in a row on one tab: does the second repeat the first? And what's on each line?**

It doesn't repeat. In Claude's browser use tool (`browser_toolset_20260801`), the optional members `read_network` and `read_console`, both disabled by default, are incremental per tab. A call returns only the entries gathered since that tab was previously read, so the second call holds just the requests made in between.

Each result is text with one entry per line. A `read_network` line gives a request's method, URL, status, MIME type, and timing. A `read_console` line gives a log, warning, or error entry. Your executor produces this text, so it needs to remember how far each tab has been read. The entries are page-controlled, so redact credential-like values you don't want Claude to see.